**I keep seeing values like `sesrsc_01ABC...` around Claude Managed Agents sessions. What are they, and can I get one back if I didn't save it?**

That value is a session resource ID. Every resource on a Claude Managed Agents session, such as a mounted GitHub repository, has an `id` field (`ID` in the C# and Go SDKs), and you supply it when you update that resource, for example to rotate the repository's authorization token.

The `id` comes back when the session is created. If you didn't store it then, call `GET /v1/sessions/{session_id}/resources`. In Python:

```python
listed = client.beta.sessions.resources.list(session.id)
repo_resource_id = listed.data[0].id
print(repo_resource_id)  # "sesrsc_01ABC..."
```

Managed Agents is in beta and requires the `managed-agents-2026-04-01` header.